**Gateway starts, but warns that sign-ins will fail**

A Claude apps gateway can boot successfully and yet log a warning that sign-ins and refreshes will fail. With certificate client authentication (`private_key_jwt`, available from Claude Code v2.1.284 on the gateway server), that warning means the client certificate is past its expiry or has not become valid yet. Startup isn't blocked in either case. The fix is to replace the certificate loaded through `oidc.client_assertion` in `gateway.yaml` and restart, since the gateway reads it only at boot.